Add Project Tag Value, a Claude Admin API endpoint in beta for eligible Claude Enterprise organizations, can be called with curl. This command adds the value `x` to the project tag key whose ID is in `$PROJECT_TAG_KEY_ID`:

```bash
curl https://api.anthropic.com/v1/organizations/apps/project_tag_keys/$PROJECT_TAG_KEY_ID/values \
    -H 'Content-Type: application/json' \
    -H 'anthropic-version: 2026-10-21' \
    -H 'anthropic-beta: ce-project-tags-2026-10-09' \
    -H "Authorization: Bearer $ANTHROPIC_API_KEY" \
    -d '{
          "value": "x"
        }'
```

The `anthropic-version` header is optional, whereas `anthropic-beta` is required. The key must be an organization-level Admin API key with the `write:project_tags` scope.